A request to the Claude API can carry multiple `image` content blocks, which are the message elements that deliver pictures to the model. Claude analyzes all of the images in that request jointly, so one prompt can ask about how they relate to each other. Typical uses include comparing images, asking what differs between them, and working through a sequence such as the pages of a document.